The source-management skill of Anthropic's Enterprise Search plugin notes that MCP sources, the tools connected through MCP servers, may have rate limits, and it describes how to recognize them. It lists three typical signs: HTTP 429 responses; error messages that mention "rate limit", "too many requests" or "quota exceeded"; and responses that are throttled or delayed.